**Sending the last enrollment command for a brewery planner**

Everything looks ready at a brewery production-planning vendor: terms accepted, AWS account linked, and one command left before client breweries' Claude requests on Amazon Bedrock can run without being stored. The engineer wants to know what that command is and how to tell that it worked.

It is the opt-in for offering zero data retention (ZDR) to end customers. Three conditions come first: Anthropic has approved the AWS account, the account's program status reads `eligible`, and all traffic that isn't eligible has left the account. The last condition matters because opting in covers everything the account sends to the models in AWS's program.

```bash
aws bedrock put-trusted-access-program-account-enrollment \
  --program-identifier anthropic-zdr-platform \
  --opt-in enabled \
  --region us-east-1
```

A status of `enabled` means the account is opted in. Checking models and setting the retention mode follow as a separate step.